**Q: Which performance numbers can Lena (Extuitive) pull, and how finely can I slice them?**

According to its Claude marketplace listing, Lena reads six metrics live from Meta Insights: spend, ROAS (return on ad spend), CPA (cost per acquisition or action), CTR (click-through rate), conversions and purchase value. You can read them at four levels: account, campaign, ad set or ad. Lena can also break the figures down by age, gender, country, placement, device, hour or dynamic creative asset. One prompt that the listing suggests uses this data directly: "Which ads spent the most this week and what was their ROAS?"